Carrying a server's structured log messages to the client over the Model Context Protocol (MCP) requires extra parts in the core specification: types for log messages, a set of severity levels, and a `logging/setLevel` request. Every client and server has more to implement as a result, for little value in return. That imbalance is a reason why the feature, MCP Logging, was deprecated by SEP-2577, the proposal dated 2026-04-14.